A freelance translator named Tomás sees a Claude sign-in button on a glossary-management site. He hesitates: would clicking it let the site read his conversations with Claude or see which subscription he pays for?

It would not. The button uses Sign in with Claude, a beta feature in which Claude acts as an OpenID Connect provider, meaning Claude confirms to the other app who is signing in. The glossary site receives an ID for Tomás that is unique to that app, and it can ask for his name and his email address. His Claude data, his plan and his billing stay out of its reach. The same limits matter to the site's developer: the app-specific ID, name and email are what the app can work with, so features that depend on a user's Claude plan or chats can't be built on this sign-in.